**Customers failing one after another as tokens expire**

Requests for Linked billing customers can begin failing one customer at a time, each at the moment their access token runs out, until all of them fail. That pattern appears when refreshes have stopped, for example because someone cleared the app's default workspace or turned off **Offline access**. If one customer's refresh token is lost, that customer stays unbillable until they link again. Both outcomes apply when operator-only authentication, the default that lets the operator service account bill without a customer token, has been turned off. Claude Platform OAuth is a Beta Service.